**Self-hosted runner pools in the compliance activity feed**

Claude Code sessions can run on self-hosted runners, which are grouped into pools, and each pool has a queue of sessions. The Compliance API endpoint `GET /v1/compliance/activities` returns a paginated list of activities for the authenticated tenant, and two of its activity types describe changes to an existing pool.

The first is `claude_code_runner_pool_session_queue_updated`. It appears when an admin changes where a session stands in its pool's queue. Three interventions are covered: the admin requeued the session onto a different runner, dismissed it from the queue, or re-admitted it for another runner provisioning attempt. The `action` field states what changed, using one of four values:

- `"requeued"`
- `"dismissed"`
- `"provisioning_retried"`
- `"unspecified"`

The affected session is named in `session_id`, a value such as "cse_01HX...". The pool whose queue holds the session is given in `runner_pool_id` (for example "ccpool_01HX..."), an optional field that is filled in when the pool is known. A requeue can carry one more detail: the optional `excluded_runner_id`, such as "ccrunner_01HX...", identifies the runner the session was moved off. It names the runner the session left and applies when `action` is `"requeued"`.

The second type, `claude_code_runner_pool_updated`, concerns the pool itself. It records that the pool's settings were updated and includes `runner_pool_id` along with `display_name`, the name the pool has after the update. The earlier name is in the optional `previous_display_name`. That field is absent in two different situations: the name did not change, or the previous value was unavailable. Its absence alone therefore cannot show that the pool kept its name.